`output.replace("<", "&lt;").replace(">", "&gt;")` escapes the angle brackets in what a slow tool produced before it goes into a `tool_result`. Anthropic's Python loop for async tools on the Claude Messages API treats real output as untrusted text, so it also adds a prefix that states the origin. Apply the same handling to an error that quotes the output. The prefix names the work too, which can help Claude tell calls apart.

```python
return f"Output of the tests of {package}:\n" + output.replace("<", "&lt;").replace(">", "&gt;")
```